**Q: A device on our network seems to reject the TLS handshake from the newer self-hosted Agent Proxy for Claude Code. Can I go back to the old behavior and just leave it that way?**

You can switch back, but treat it as temporary. Set this environment variable on each copy of the proxy and restart it:

```
SELF_HOSTED_AGENT_PROXY_DISABLE_STRONG_TLS=true
```

The whole proxy then uses the TLS key exchange of its earlier releases. Repeat the request that failed. If it still fails, remove the variable and restart the proxy again. If it works, remove the variable and restart once the program, server, or device that refused the handshake accepts the default key exchange.